# Incident review: the supplier price feed that answered too late

**Summary.** A purchasing assistant built on Claude Sonnet 5.5 and the Claude API uses programmatic tool calling, in which Claude writes code that calls the application's tools from inside a code execution container (tool version `code_execution_20260120` or later). One tool, a supplier price lookup, sometimes took six minutes, and those runs produced incomplete price comparisons.

**Cause.** When Claude's code calls a tool, the API response pauses until the application sends back a result. The paused response includes an `expires_at` timestamp, and our job queue had scheduled replies against it. That was a misreading. The timestamp lands later than the moment the call times out, so a reply sent just before it is already too late. Claude's code waits roughly 4 minutes for a result and then stops.

**What slowed the diagnosis.** We kept no record of tool calls, so nobody could reconstruct the order of events. We had also never timed the price lookup by itself before letting Claude call it from code.

**Actions.**

1. The queue now sends each tool result the moment it is ready and no longer schedules against `expires_at`.
2. The lookup is being reworked to run faster, with the 4-minute wait as the limit to stay well inside.
3. Every tool call and every result is logged, so the flow can be followed afterward.
4. Each log line records the `caller` field, which confirms whether the call was programmatic, and the container ID, which shows whether containers are being reused as intended.
5. New tools are tested on their own before programmatic calling is enabled for them.